**What to do with a 500 `api_error`**

`api_error` marks a Claude API failure that occurred unexpectedly inside Anthropic's systems, and its status is 500. Before retrying, read the `x-should-retry` response header: a value of `false` means you should not try again. For an error that persists, contact support and include the request ID. Check the type too, because a 500 can instead carry `timeout_error`, which is a timeout and is handled differently.